A publishing house is reviving a manuscript-formatting assistant and sees its old Amazon S3 bucket still offered as a storage choice. The permissions on that bucket were stripped months ago. The developer plans to pick it and let any error reveal the problem.

An error may never come. With customer-owned storage for Enterprise Frontier Safeguards (EFS, in beta), a bucket whose IAM roles were removed must not be selected for a workspace until the roles are back. On Claude Platform on AWS, or when the roles have fixed names, Anthropic doesn't check a **Draining** bucket (one that a workspace used before and none uses now) ahead of the save. The save can go through even though Anthropic can't write to the bucket.

With Terraform, an apply recreates the roles. With CloudFormation, redeploying the template doesn't restore access, so the developer contacts the Anthropic account team first.